# Worked Example: Cleaning Up a File-Sharing Account with Claude in Chrome

Dana, on a Pro plan, asks Claude in Chrome to tidy a project folder on a file-sharing website: rename some documents, download one report, and empty the trash. Suppose this is one of the websites where Claude needs approval for every action.

**Step 1: The first request.** A **New permissions required** prompt appears in the extension side panel with three options: "Allow this action," "Always allow actions on this site," and "Decline." Dana selects "Allow this action."

**Step 2: The second request.** That choice covered a single action, so Claude asks again before the next one. Dana approves several steps this way. It is the safest option when using the extension, because she reviews and approves each of Claude's actions.

**Step 3: A broader grant.** Dana trusts this site completely, so she switches to "Always allow actions on this site." Claude works through the remaining renames without asking each time.

**Step 4: The download.** Claude stops and asks for explicit approval. Downloading a file is one of three protected actions that still require approval under "always allow." The other two are entering potentially sensitive information into a page and granting authorizations.

**Step 5: The trash.** Emptying trash is a permanent deletion, as is deleting emails, files, or messages, and Claude needs Dana's explicit permission to do it. This requirement holds in every permission mode (Manually approve, Automatically approve, or Skip all approvals). The same rule covers modifying permissions settings, granting authorizations, and inputting potentially sensitive information into websites.